**Repeated 403s and shared credentials on a Claude Tag AWS role**

Persistent 403 responses from AWS cause Claude to sign in to a federated role again within about five minutes (current behavior, may change). Apart from that case, many requests from one agent may carry the same credentials until close to their expiry, and several sets of credentials may be active for that agent at once. These patterns describe how Claude Tag's federated agent access handles an AWS role session.